Injection attacks and unauthorized access to resources are the two threats that the Model Context Protocol (MCP) names for prompt templates, which servers expose and clients retrieve. To prevent them, an implementation of the 2026-07-28 specification checks with care everything that goes into a prompt and everything that comes out. This validation of all prompt inputs and outputs is a MUST, and it forms the security rule for MCP prompts.